**We already expose tools from our MCP server. What would serving skills from it add, and when is it worth doing?**

Skills served through the Model Context Protocol (MCP) Skills extension suit reusable workflows that combine several tools or need supporting references. Code review and document processing are typical cases. A skill is a directory with a `SKILL.md` file of instructions and optional supporting files.

Serving skills over MCP brings two benefits. First, the instructions stay with the service that they describe, which in your case is the server that offers the tools. Second, clients can discover the available workflows from metadata and load the instructions and supporting files only when those are needed. SDK and host support for the extension is still being implemented.